A grant-writing tool has an agent revise a proposal repeatedly against a scoring checklist. Writers sometimes stop the process halfway, and the developer wants the history screen to label those runs as stopped by the user.

In Claude Managed Agents, this kind of rubric-graded iterate loop is called an outcome and is started with a `user.define_outcome` event. When an outcome is active and the client sends `user.interrupt`, the agent halts, and the interrupt also marks `span.outcome_evaluation_end.result: "interrupted"`. The tool can read the `result` field of `span.outcome_evaluation_end` to set its label. The turn's `stop_reason` does not help here, because an interrupted turn ends with `end_turn`, just like one that finishes naturally.

The marking does not happen at a budget pause. While the session is paused with `budget_reached`, the interrupt is accepted and ignored, so it does not produce an `"interrupted"` result.